When control of an acquisition target changes, one of its contracts might say nothing, require consent, require consent that cannot be unreasonably withheld, terminate automatically, call only for notice, or give the counterparty a right to terminate. The M&A diligence schema in Anthropic's claude-for-legal repository (tabular-review skill) sorts each agreement into one of those outcomes:

```yaml
      options: [silent, consent_required, consent_not_unreasonably_withheld, automatic_termination, notice_only, counterparty_right_to_terminate]
```

Its prompt also asks what the trigger is and what follows. The column that records this is labeled "Change of Control" and has the id `change_of_control`.